**Fixing `could not resolve <host>` behind a proxy**

The error `could not resolve <host>` can appear when Claude Code's Monitor tool opens a WebSocket watch from behind a proxy. The fix is to let the proxy perform the hostname lookup, though addresses found by a proxy aren't checked by Claude Code, so blocking private, link-local, or cloud-metadata ones falls to the proxy. On v2.1.319 or later, restart Claude Code with `CLAUDE_CODE_PROXY_RESOLVES_HOSTS` set to `1`.